Administrators of Claude Code received two new controls in release 2.1.133. On Linux or WSL, when the bubblewrap or socat binary sits in a custom location, managed settings can name it: `sandbox.bwrapPath` for bubblewrap and `sandbox.socatPath` for socat. Separately, an admin who wants SDK `managedSettings` (the parent tier) to take part in the policy merge can opt it in through an admin-tier key whose values are `'first-wins'` and `'merge'`. That key is `parentSettingsBehavior`.